An unset `ANTHROPIC_BASE_URL` leaves the `ant` CLI able to send a request to `api.anthropic.com` when it was meant for a self-hosted Claude Managed Agents server. Everything in that request travels with it, whether a key, a secret, or other data. Passing or activating the login profile does not rule this out. Two cases show why: `ant beta:worker` commands ignore `--profile`, and other commands stop using the active profile once `ant auth logout` has been run.